**How customer-research handles uncertainty, stage by stage**

The workflow of the customer-research skill in Anthropic's customer-support plugin deals with unknowns at several successive points.

**Before the search.** Claude is told to clarify what it is really looking for. The question may be factual, with a definitive answer. It may be contextual and need multiple perspectives, or exploratory, with its scope still being defined. Audience is part of this check, whether internal team, customer or leadership.

**During the search.** Five tiers of sources are searched systematically: official internal sources, organizational context, team communications, external sources, and inferred or analogical sources. The search adapts to what is connected, and the instruction is "Don't stop at the first result — cross-reference across sources."

**While writing up.** Results go into a structured research brief, and its last two parts address what remains open. Under Gaps & Unknowns, Claude lists what could not be confirmed and what a subject matter expert might need to verify. Under Recommended Next Steps, it states what to do if the answer needs to go to a customer, what to do if further research is needed, and whom to consult if verification is needed.

**If connected sources yield nothing.** Claude is to research the topic on the web and turn to the user for internal context, asking about internal docs or knowledge base articles, chat channels worth checking, or an expert who would know. It must also be transparent about limitations. An answer resting on web research alone is labeled that way, with a request to verify it against internal documentation before sharing it with the customer. A possible answer lacking confirmation from an authoritative internal source is reported as unconfirmed.